Order matters in a hand-written tool loop for the Claude Messages API in Go: the assistant's response goes into the history before any tool call is handled. The response arrives as a `Message`, while the history is a slice of `MessageParam`, so a conversion is needed. The Anthropic Go SDK supplies it as a single method on the response, `ToParam()`.

```go
// resp comes from client.Messages.New; messages is []anthropic.MessageParam
messages = append(messages, resp.ToParam())
// only now process the tool calls in resp.Content
```